**Authentication for List Service Account Workspace Members**

The Claude API endpoint List Service Account Workspace Members (`GET /v1/organizations/workspaces/{workspace_id}/service_accounts`) requires an OAuth access token carrying the `org:admin` scope. There are two ways to get such a token. One is a workload identity federation (WIF) rule, and the other is this login command:

```bash
ant auth login --scope org:admin
```

Admin API keys are not accepted on this endpoint.